**Q: The Zoom plugin's WebSocket handler deals only with meetings starting and ending, doesn't it? I need to see who joins.**

It handles joins and departures too. In the Zoom plugin guide "Retrieve Meeting Details and Subscribe to Events," the handler switches on the message's `event` field and covers four event types: `meeting.started`, `meeting.ended`, `meeting.participant_joined` and `meeting.participant_left`. The meeting topic comes from `payload.object.topic`, and the participant's name comes from `payload.object.participant.user_name`. Here `trackedMeetings` is the set of meeting IDs being followed, and `meetingId` is the ID taken from the payload.

```javascript
const { event: eventType, payload } = event;

switch (eventType) {
  case 'meeting.started':
    console.log(`✅ Meeting started: ${payload.object.topic}`);
    break;
  case 'meeting.ended':
    console.log(`🏁 Meeting ended: ${payload.object.topic}`);
    trackedMeetings.delete(meetingId);
    break;
  case 'meeting.participant_joined':
    console.log(`👋 ${payload.object.participant.user_name} joined`);
    break;
  case 'meeting.participant_left':
    console.log(`👋 ${payload.object.participant.user_name} left`);
    break;
}
```